**The max-turns limit with streaming input**

The max-turns limit of the Claude Agent SDK (`max_turns` in Python, `maxTurns` in TypeScript) has a specific behavior under streaming input, where user messages are streamed in while the loop runs. A message still queued when a turn ends at the limit stays queued, and Claude Code doesn't add it to that turn's last model call. Instead, Claude Code starts a new turn for the message, and the max-turns count starts over for that turn.